"its test no longer runs here; a person decides" is the wording for a finding whose test cannot run on a pull request's new head. Such a finding drops out of the exit code yet still counts for people. Other outcomes after a later push are decided without calling a model: a proof test that passes now marks the bug as fixed since, and one that keeps failing leaves the finding in the comment. Unproven findings remain folded away and get no rerun. The pull request review crew in anthropics/claude-quickstarts works this way.